An engineer on a launch call says a new data use is technically fine, yet product counsel has a nagging sense that customers would be uneasy if they knew about it. She wants a plain way to raise that feeling without pretending it is a legal rule. The pia-generation skill in Anthropic's privacy-legal plugin (claude-for-legal repository) builds exactly this into its intake for a Privacy Impact Assessment. One of its questions for the product team is "Would users be surprised this is happening?" The skill names this the "creepy test" and describes it as "not a legal standard but a useful one." Counsel can put the question to the team alongside the skill's other harm questions about leaks, discrimination and opt-outs, while being clear that a surprising answer is a signal worth examining, not a finding of unlawfulness.